**The datapack-builder skill: purpose, scope and accuracy standard**

Anthropic's GitHub repository anthropics/financial-services contains an Investment Banking plugin, and one of that plugin's skills is datapack-builder. The skill is a set of instructions for Claude on building a data pack, which is a standardized Excel workbook of financial data ready for investment committee review. It serves private equity, investment banking and asset management. The data can come from CIMs (Confidential Information Memorandums), offering memorandums, SEC filings, web search or MCP servers, and the work consists of extracting, normalizing and standardizing it.

Four uses are named for the skill: M&A due diligence, private equity analysis, investment committee materials, and standardizing financial reporting across portfolio companies. Two are ruled out: simple financial calculations and work on data packs that are already completed.

Excel handling is delegated. Throughout the workflow, Claude is told to use the xlsx skill for all Excel file creation and manipulation.

The first of the skill's critical success factors is data accuracy, labeled "Zero Tolerance for Errors". It has five requirements:

- Every number is traced to its source document with a page reference.
- Calculations are exclusively formula-based, with no hardcoded values.
- Subtotals and totals are cross-checked for internal consistency.
- The balance sheet is verified to balance: Assets = Liabilities + Equity.
- Cash flow is confirmed to tie to balance sheet changes.

The skill states the stakes for all of its critical success factors in one sentence: "Failure on any point makes the deliverable unusable."